**Claude Code: `a row past the limits of the band; nothing was drawn`**

```text
hooks: ui.render (AbovePrompt) refused: a row past the limits of the band; nothing was drawn
```

Claude Code writes this line when the rows that mods draw above the prompt don't fit the band's limits together. The ending should not be read literally: although it says nothing was drawn, the rows that fit still draw. To recover a missing row, have the mods' `ui.render` hooks return smaller trees, or ask their authors to make that change.